While Anthropic reviews an Enterprise Frontier Safeguards (EFS, in beta) application, its page in the Verification Portal serves as the tracker. It shows when to expect a decision, and it lists anything that the applicant has to answer or try again. The decision itself comes by email from Anthropic, and the company's next step then depends on the status that the page shows.